**With Security Guidance enabled in Claude Tag, vulnerable code can't land in our repo, right? I was thinking of relaxing our merge rules.**

Keep the merge rules. Security Guidance, Anthropic's plugin that has Claude review the code it writes from Slack channels, isn't a gate. It flags vulnerabilities such as injection, cross-site scripting, and hardcoded secrets, and it suggests fixes, but it doesn't block a commit or a push.

If you want review to be mandatory before code merges, enforce that in the repository itself with branch protection and required checks. The two work side by side: the plugin leads Claude to address findings or report them in the Slack thread, and your repository's settings decide what is allowed to merge.